`ALLOWED_COMMANDS` is the bash allowlist of the Autonomous Coding Agent Demo in Anthropic's claude-quickstarts repository, and it lives in `security.py`, the file for command allowlisting and validation. An allowlist names the only commands that are permitted. The demo's README lists `ls`, `cat`, `head`, `tail`, `wc`, `grep`, `npm`, `node`, `git`, `ps`, `lsof`, `sleep` and `pkill` (dev processes only) as permitted. Adding commands to `ALLOWED_COMMANDS` or removing them from it changes which bash commands the agent may run.